Westlaw and Practical Law are the two foundations named in a Claude marketplace listing for a Thomson Reuters connector. Westlaw is credited there with supplying authority, and Practical Law with supplying guidance. On that basis, the listing claims, the product delivers "fiduciary-grade agentic AI." The product described in these words is CoCounsel Legal, which the CoCounsel Legal connector brings into Claude.